The lead of a small backend team set up an automated, scheduled review of application errors from an Anthropic sample. Hearing that the sample has been relocated, she asks how much her team must relearn before adopting the new copy.

Her setup came from the Sentry × Claude Managed Agents example, which moved from anthropics/claude-cookbooks to anthropics/claude-quickstarts. The scheduled triage runs the same way as it did in the old version. Two things changed in the move.

The first is how the vault, environment and agent are defined and created. They are now described in `agents/sentry-triage/*.yaml` and created with `./agents/setup.sh` and the `ant` CLI, and the old Python setup scripts are gone. The second is how the model is set: the `COOKBOOK_MODEL` override no longer exists, and `model` is set in `agents/sentry-triage/agent.yaml`.